A hospital librarian receives reference lists from clinicians every week. Some arrive as bare ID numbers, some need reformatting for a journal, and a few contain papers that may have been withdrawn or may never have existed as cited. She wants one add-on for Claude that covers all of these jobs.

Scholar Sidekick, an MCP plugin listed in the Claude marketplace, is built for this range of work. It resolves scholarly identifiers such as DOIs and PMIDs into structured bibliographic metadata, formats citations in 10,000+ CSL styles, and exports references to formats such as BibTeX and RIS. It also runs three checks on individual citations: retraction, open access and citation verification. The plugin's page is at claude.com/marketplace/plugins/scholar-sidekick, where an "Add to Claude" link is provided.